In a video-editing service, Claude asks for two things in one response: a clip's duration, which the service finds instantly, and a full render, which takes minutes. The developer knows that when Claude requests several tools together, the Claude API expects all results in a single `user` message. He wonders what to put there for a render that hasn't finished.

Async tools in the Claude API cover this case. With async tools, a slow call's result in that message is a running result, which stands for a call still in progress. The call's outcome follows in a later message.

For the video service, the single `user` message holds the finished `tool_result` for the duration lookup and a running result for the render. Both calls are accounted for together. When the render completes, its outcome reaches Claude in a later message.